The 24-hour schema cache behind Claude API structured outputs normally spares repeat requests the compilation cost that a new schema incurs. Claude Opus 5.6 and Claude Sonnet 5.6 are an exception: they can compile the same JSON output schema (`output_config.format`) again on a later request. Compiling often can return a 429 or 529 error, so applications on these models should be ready to handle both status codes.